**Q: My Windows bot joins the Zoom meeting, but raw recording won't start. Is waiting for the host to grant permission my only choice?**

No, although missing recording permission is the cause. For the Zoom Meeting SDK on Windows, the reference in the Zoom plugin of Anthropic's knowledge-work-plugins repository gives four options. You can wait for the host to grant recording permission. You can ask for it by calling `RequestLocalRecordingPrivilege()`. You can supply a recording token in the `app_privilege_token` field of the JoinParam, the parameters used to join the meeting:

```cpp
params.app_privilege_token = recording_token.c_str();
```

The fourth option is to join as host using `onBehalfToken`.